"Can I get one overview of how we're bundling our transactions, something I can point at line by line in the meeting?" asks a finance director at a staking company. The bundling is done by TRES Finance rollup rules, each of which merges repetitive sub-transactions into a single daily or monthly entry.

The tres-rollup-rules skill in the TRES Finance plugin for Claude Code tells Claude how to present a listing of these rules: as a numbered markdown table. Each row shows the rule's Name, ID, Status, Interval and Date range, and a rule without a date range is marked "indefinite". The row also carries the key rule filters, namely wallet, asset, direction and fees, plus any optional filter set on the rule. From that table the director can see what each rule covers and refer to it by its row number or ID.